**The botify-mcp skill**

`botify-mcp` is one of two skills in the Botify plugin for Claude. It guides Claude to call the tools of Botify MCP, Botify's connection to AI assistants, correctly. The skill also covers fanning a tool out with `batch_run`, so that lists of URLs or rows never enter the conversation. According to its description in the Claude marketplace, it is meant for use whenever the user is on the Botify MCP or asks to run a tool on many URLs.